MAINTAINERS.md in the Model Context Protocol (MCP) repository is where an author finds potential sponsors for an SEP, an MCP proposal, under SEP-1850 (accepted 2025-11-28). The author requests a sponsor from the Maintainers list by tagging candidates named there, then waits for sponsor assignment. When one of them agrees, that sponsor assigns themselves to the SEP and updates its status to `Draft`. A sponsor is a Core Maintainer or Maintainer who champions the proposal through review.